**The `/doctor` command in the Databricks plugin**

`/doctor` is a command included in the Databricks plugin for Claude. It performs a read-only Databricks health check covering the CLI, profiles, and auth validity, the last of these via one API call. Passing `full` widens the check so that it also looks at compute and recent job failures.

```
/doctor
/doctor full
```